**Q: One of my tools threw an exception inside the Anthropic SDK's Messages tool runner. I figured that would kill the loop and end the runner's span, but the trace kept going. And what status do I get if I stop the runner myself?**

An error raised by a tool's code doesn't stop the loop. The tool span for that tool use gets the OpenTelemetry status `ERROR`, and the runner carries on, so look at the tool span to find the failure.

The `anthropic.messages.tool_runner` span closes when the loop ends. If your application stops the runner, that span's status is left unset, the status for a step that stopped without completing or failing.